Creating a new memory store and seeing the existing ones are two separate operations in the beta Memory Stores API for Claude, although they use an identical URL. The HTTP method tells them apart. The operation named Create a Memory Store is `POST /v1/memory_stores`, while the one named List Memory Stores is `GET /v1/memory_stores`.